A biotech equity analyst covers a company whose main study reads out next year. Her portfolio manager wants a number for the odds that the study works, along with the reasoning behind that number.

Clinical Trial Forecast, a skill in Anthropic's life-sciences GitHub repository (anthropics/life-sciences), is built for this question. A skill there is a domain-specific workflow that extends Claude's expertise, and this one estimates the probability that a registered clinical trial meets its goal. It runs in Claude Science.

The analyst gives Claude three things: the trial's NCT id (its ClinicalTrials.gov identifier), her question and a folder of source files. Claude returns a probability of success, a cited report and the simulation model behind the number. Her manager can therefore read the citations and inspect the model as well as the headline figure.